# Briefing: interfaces and authentication in riv2025-long-horizon-coding-agent-demo

**Subject.** anthropics/riv2025-long-horizon-coding-agent-demo is an archived Anthropic repository from the AWS re:Invent 2025 demo. Its harness, the system that runs an autonomous coding agent, has a different interface from Canopy, the demo app that the agent builds. The details below come from its ONBOARDING.md.

**The harness.** It exposes no HTTP endpoints and works through four channels:

1. AWS Bedrock AgentCore invocation: `invoke_agent.py` calls `bedrock_agentcore.runtime.invoke_agent()` with a JSON payload.
2. GitHub polling: every 5 minutes, `issue-poller.yml` polls the GitHub API for approved issues.
3. AWS SSM parameters, through which the agent reads and writes state. The issue number being built is in `/claude-code/current-issue`, the active session ID is in `/claude-code/session-id`, and the CDK workflow's deployment status JSON is in `/claude-code/infra/deploy-state`.
4. Git: the agent's output is commits to the `agent-runtime` branch.

**Canopy.** The generated app exposes a REST API through API Gateway and Lambda. Its specification, `BUILD_PLAN.md`, lists expected endpoints that include:

- `POST /projects`, `GET /projects`, `GET /projects/{id}`, `PATCH /projects/{id}`
- `POST /projects/{id}/issues`, `GET /projects/{id}/issues`, `PATCH /issues/{id}`
- `POST /projects/{id}/sprints`, `PATCH /sprints/{id}`
- `POST /issues/{id}/comments`

Zod schemas in the generated `shared/` package define all request and response types.

**Authentication.** The harness relies on AWS IAM throughout. The AgentCore container uses the `claude-code-agentcore-role` IAM role, and GitHub Actions uses OIDC with a dedicated IAM role configured in the CDK stack. Canopy uses API Gateway without auth, because it is a demo app.